Anthropic Human Review is an Anthropic team's review of what safety monitoring finds on Claude Platform. Turning it off ends Claude Code data sharing in the Development Partner Program, and the effect reaches the whole organization. Because Enterprise Frontier Safeguards (EFS) turns off Human Review when it is enabled for a workspace, a single EFS workspace is enough to end that data sharing.